**Q: We assumed archiving deployments was already out of beta, so our script sends no beta flag. Is that right, and which version string should go with it?**

That assumption is off: Archive Deployment (`POST /v1/deployments/{deployment_id}/archive`) belongs to the beta Claude API, as part of Managed Agents. Anthropic's example requests identify the beta and the API version with these two headers:

```
anthropic-beta: managed-agents-2026-04-01
anthropic-version: 2026-10-21
```

The same pair appears in all three published examples: the direct Claude API, Claude Platform on AWS, and Google Cloud (Anthropic managed). Both headers are typed as optional on this endpoint, but including them makes your script match the examples. Keep the two dates straight: `2026-04-01` is part of the beta name, while `2026-10-21` is the API version.